**Worked example: a resumed Claude Desktop session needs Amazon Bedrock's own address**

A developer connects Claude Desktop to the Linux host `build01` over SSH, chooses a saved session with `/resume`, and sees:

```text
Resumed sessions need Amazon Bedrock's own address, which isn't set on the host.
```

A colleague on a version older than Claude Desktop 19.9903.0 gets the same error with an opening of `A resumed session can only use Amazon Bedrock's own address`.

The developer has two ways to keep working before anything is fixed: start a new session, or resume this one in a terminal on `build01`.

The administrator considers two causes. The first is a launcher, which Claude Code is started through on hosts that have one. A launcher that points requests at a proxy or gateway must be changed to send resumed sessions to Amazon Bedrock's own address. This host has no launcher, so the administrator moves to the second cause and inspects the SSH user's environment for `AWS_ENDPOINT_URL`, `AWS_ENDPOINT_URL_BEDROCK` and `AWS_ENDPOINT_URL_BEDROCK_RUNTIME`. The first is set to an address that isn't an Amazon Bedrock endpoint, and the fix is to unset it.

The administrator leaves `allowedProviders` in the host's managed settings alone, because new sessions on `build01` still work. Widening that list is right only when a new session fails too, and then the change is to add the provider in use, with no provider other than `bedrock` and `mantle`. A list that holds more than those two makes the device's `main.log` line about resuming on the host end in `wider_list_in_force`. A different ending, `other_provider`, would show that Claude Code on the host names a provider other than Amazon Bedrock.